An accountant searching an AWS or Azure bill for token counts priced per million tokens (MTok) will not find Claude invoiced that way on marketplace platforms. Usage of Claude Platform on AWS arrives through AWS Marketplace, usage of Claude in Microsoft Foundry arrives through the Azure Marketplace, and in each case it appears as one line item. That line is measured in a unit that serves only Marketplace Platform invoicing, the Claude Consumption Unit, abbreviated CCU.